# Where to look: a decision guide to Claude Code's messages

Claude Code 2.1.281 (September 23, 2026) made several messages and recovery paths more informative. Match the situation to the place that explains it.

| Situation | Where to look | What 2.1.281 changed |
|---|---|---|
| A cloud session in Claude Code on the web can't open a file | The file card | It said whether the file no longer exists or the session's permission settings block reading it |
| A local dev server can't bind a port under the sandbox on macOS | Claude's reply | Claude pointed to `sandbox.network.allowLocalBinding` |
| A settings `env` variable isn't taking effect | The debug logs | They named variables ignored because the launch environment already sets them |
| Instruction files may have grown too large | The large CLAUDE.md notice at startup | It also counted instruction files together |
| "Prompt is too long" appears after one very large first prompt | The recovery summary | That prompt was summarized on its own instead of being left out |

Some of these lead to a choice. With the file card on the web, a missing file and a permission block are different problems, and only the second sends you to the session's permission settings. With an ignored `env` variable, the value already present in the launch environment is the reason, so that environment is the thing to inspect.

The startup notice deserves attention even when no single file looks big, because the combined count catches many mid-sized files and @-imports. The port-binding guidance was reported for macOS.